**XML tags in a skill description, and same-named commands**

*I put `<example>` blocks in my `SKILL.md` description. I've also got two command files with the same filename in different subfolders of `commands/`. Will either block the upload?*

The tags will. The Claude Enterprise Plugins API requires each `SKILL.md` to have valid YAML frontmatter with `name` and `description`, and neither value may contain XML tags such as `<example>`. This covers skills in `skills/` and in any path the manifest lists under `skills`.

Your commands are normally fine. Names must be unique among skills, among commands and among agents, but a command or agent inside a subfolder of `commands/` or `agents/` has that subfolder in its name. The exception is a file or subfolder that the manifest names directly, so check for clashes there.